**The local address `http://127.0.0.1:6274`**

A URL beginning with `http://127.0.0.1:6274` appears when a developer runs this command from the Python SDK for the Model Context Protocol (MCP):

```
mcp dev mcp_server.py
```

When nothing opens automatically, the fix is to paste the complete URL, exactly as printed, into a browser. The page at that address is the MCP Inspector, which is used to test and debug the MCP server.